**Three consults in one request, three separate limits**

Picture a coding agent whose executor model asks Claude Opus 5.6 for advice three times during a single Messages API request. With a cap of 2048, every one of those consults may produce up to 2048 tokens of thinking plus text, because the allowance is per call and is not divided among them. The setting responsible is `max_tokens` inside the definition of the beta advisor tool, shown here in Python:

```python
tools = [{"type": "advisor_20260301", "name": "advisor", "model": "claude-opus-5-6", "max_tokens": 2048}]
```

The option does not exist for advisors in Managed Agents.